**Q: A teammate told me the claude-automation-recommender skill's "block sensitive files" hook covers more than `.env`, even the `.git` folder. Is that true?**

Your teammate is right. The skill, which ships in the claude-code-setup plugin for Claude Code, recommends a PreToolUse hook that blocks Edit/Write to three groups of paths. A hook here is a command that runs automatically in response to a Claude Code event.

The first group is environment files: `.env`, `.env.local` and `.env.production`. The second is secret files: `credentials.json` and `secrets.yaml`. The third is the `.git/` directory, which holds git internals. The stated purpose of the hook is to prevent accidental secret exposure or git corruption.